# Case study: what did the script do?

A member of a Claude Enterprise organization asks Claude to clean up a sales dataset. The claude.ai chat continues in a session in the cloud. There Claude runs a script that writes several scratch files, hands a lookup task to a subagent, and gives the member a finished spreadsheet. A colleague later reconstructs the work through the Compliance API, starting with Get chat messages. That endpoint does not return everything that happens in such a session, and the colleague meets each of its three gaps.

*"Where are the scratch files?"* They stayed in the session. Files that Claude does not give the user appear in neither `files` nor `generated_files`, and there is no endpoint that downloads them. The finished spreadsheet is different, because Claude delivered it.

*"Which web pages did the subagent open?"* The chat shows the delegation, its result, and any files or artifacts that the subagent created or sent. The subagent's other tool calls, connector and web calls among them, are in the remote session transcript. Two cautions apply when reading that transcript. The calls carry no mark that a subagent made them. And if the subagent ran a skill or another subagent, the calls inside it are not always returned.

*"Which hosts did the script try to contact?"* No endpoint lists the network connections that a session attempts. The only evidence is in the tool calls and results that the endpoints return. In chat messages, those are `tool_use` blocks (the tool's `name` and `input`) and `tool_result` blocks (the output).

The colleague's write-up lists the spreadsheet as retrieved, the subagent's web calls as found in the transcript without attribution, and the scratch files and connection attempts as unavailable.